**Displaying your own video and leaving the session**

Putting the local user's picture on the page takes several steps in the React example of the partner-built Zoom plugin (anthropics/knowledge-work-plugins), which uses the Zoom Video SDK. The component awaits `stream.startVideo()`, then looks up the current user with `client.getCurrentUserInfo()`. It passes `currentUser.userId` and `VideoQuality.Video_360P` to `stream.attachVideo`, and the element that comes back is appended to the video container. Exiting is handled by a button labelled Leave, whose click handler calls the client's `leave()` method.

```typescript
<div ref={videoContainerRef} className="video-container" />
<button onClick={() => client?.leave()}>Leave</button>
```